**Choosing among a classifier's outputs**

How many outputs a classifier defines determines how a Claude Approvals rule can refer to it. With exactly one, the condition can use the bare name, so `"repo/change_risk <= medium"` is complete as written. With several, the condition has to say which output it means. `"repo/api_review.breaking = yes"` does so by picking `breaking` from the `repo/api_review` classifier. That dotted syntax is the `.output` form. Claude Approvals, which decides who must approve a pull request, is available in public beta to Team and Enterprise organizations.